**Q: Weekly dependency audit. Runs maybe 40 minutes, dozens of shell commands. Which Claude feature?**

Use Claude Managed Agents, which is in beta, and your job matches it in two ways. It is designed for long-running execution, meaning tasks that take minutes or hours and involve multiple tool calls, so a 40-minute audit with many commands is the intended kind of workload. For the weekly repetition, Managed Agents offers scheduled deployments, which start recurring agent runs on a cron schedule. The shell commands themselves can go through the built-in Bash tool, which runs them in the sandbox.